If the Add marketplace dialog on the Claude plugins page reports missing access and offers Connect GitHub or Install the Claude GitHub App, Claude can't yet reach the private GitHub repository you entered. Two things are required for a private repository to work as a plugin marketplace in claude.ai or the Claude desktop app: your GitHub account must be connected, which the dialog prompts for, and the Claude GitHub App must be granted access to that repository.